Avoiding rework, checking afterward that delivered code matches intent, and onboarding new engineers are all helped by a shared record of decisions and the reasons behind them. At CodeRabbit, according to Anthropic's May 27, 2026 article, that record is written with full context, gets validation from stakeholders across the team, and undergoes review ahead of implementation. Claude Code uses it as the basis for a fine-grained implementation plan. The document is the collaborative product requirements document, or PRD, that CodeRabbit's planning system produces.